Procedure coding, drug/supply coding and coding audits are named as later additions to the Claude for Healthcare plugin. The first two would be further code-system skills and the third a workflow, each slotting in next to the existing diagnosis coding skill once it is built. That plan is stated in the README of the ICD-10-CM Coding Skill.